**Field names differ from one NetSuite account to the next**

Because customers configure NetSuite heavily, a custom field found in one account may be absent or named differently in another. A connector pull that meets such a gap is not allowed to stop with a hard failure. Claude is told to fall back and to report whatever it was unable to read. This instruction is part of the connector-pull step of data-consolidate, a skill in the Claude for Manufacturing plugin.